**What kinds of checks can I put on my plugin's eval cases? I've only seen the regex one.**

There are six. When you test a Claude Code plugin with `claude plugin eval`, each case has one or more graders, which are pass/fail checks on what Claude produced. Every grader must declare a `type`, and the value is one of these:

- `regex`: matches a JavaScript pattern against a target
- `tool_used`: counts calls to a tool
- `tool_order`: checks that one tool was called before another
- `file_exists`: checks for a file Claude created
- `llm`: has a judge model vote on a rubric
- `baseline`: has a judge compare the run with a reference transcript

The key has no default, so set it in the frontmatter of each file under `graders/`. Judge-scored graders make real model calls that count against your plan's usage or API bill.